Review submission from the Claude Console isn't available for a Sign in with Claude app (beta) when the organization's default workspace is in the EU. The limit covers both the app itself and any later change to it. Moving to another workspace doesn't help, because the Console sends reviews only from the default workspace. Organizations in this position contact Anthropic support instead.